# Comparing Three Skills About an Organisation's Systems in the incident.io Plugin

Three skills in the incident.io plugin for Claude deal with knowledge of an organisation's own systems. They differ in what they work on and in whether they answer questions or produce documents.

| Skill | Works on | What it does |
|---|---|---|
| `architecture` | How the organisation's systems are built and run | Answers questions |
| `architecture-author` | Architecture docs | Writes and maintains them |
| `catalog` | The organisation's catalog in incident.io | Covers types, entries, attributes and references |

**`architecture`** handles questions. It addresses what a system is, who owns it and where it runs. Dependencies are covered in both directions, so it deals with what a system depends on and also with what depends on that system. It addresses the real names of things as well.

**`architecture-author`** handles documents. Architecture docs are the documents that say what each system is, where it runs and what it depends on. They also record the real names of things, such as cloud projects, clusters, namespaces and hostnames. This skill writes those docs and maintains them.

**`catalog`** concerns the catalog that an organisation keeps in incident.io. The catalog has types and entries, which include services, teams, components, customers, users and whatever else the organisation models there. The skill also covers the attributes of those types and entries and the references between them.